On Friday afternoon a marketing consultant with Claude Pro asked for a copy of her chat history, saw the email arrive, and left it for Monday. By then the link no longer worked.

The download link for a Claude data export expires 24 hours after it is created, and it may work only once. The file should therefore be downloaded right away. Her account is still open, so she can get a new link by repeating the export process: open Settings > Privacy on the Claude web app or Claude Desktop, click "Export data", and wait for the new email. One case has no such second try. When the link was emailed because a personal account closed, the export can't be repeated, and an expired link calls for contacting Support soon.